`server.notification()` is how the mcp-builder skill's Node/TypeScript guide (anthropics/skills, for projects already on v1 of `@modelcontextprotocol/sdk`) tells MCP clients that server state has changed. It takes an object with a `method` string: `notifications/tools/list_changed` when the tools list changes and `notifications/resources/list_changed` when resources change. The guide advises: "Use notifications sparingly - only when server capabilities genuinely change."

```typescript
// Notify when tools list changes
server.notification({
  method: "notifications/tools/list_changed"
});

// Notify when resources change
server.notification({
  method: "notifications/resources/list_changed"
});
```